**We fixed our endpoint and ran a successful test against the telemetry destination in the Claude API. I assumed that would reset the destination's health info, but it looks the same as before. Is something broken?**

Nothing is broken. Calling `POST /v1/organizations/telemetry_destinations/{destination_id}/test` leaves the destination as it was: its configuration, its `state` and its `delivery_health` do not change. A passing test therefore doesn't update `delivery_health`, and a failing test doesn't alter it either.

The outcome of the test comes back in the response to your request. Look at `result.type` there, which is `success` if the destination answered the test span with a 2xx status and `failure` if the span was not delivered.